**Three calls in a turn, and the second one fails**

Suppose Claude writes `navigate`, `left_click` and `get_page_text` in one turn of the beta SDK browser toolset (Python or TypeScript). The navigation runs first, and the click follows it. If the click fails, `get_page_text` doesn't run, because a failure stops the toolset's remaining calls for that turn. The computer toolset orders and stops its calls the same way. This sequence holds whether the tool runner waits for the response to end or starts calls mid-stream under `run_tools_eagerly` (`runToolsEagerly` in TypeScript).